A registered patent agent who triages a cease-and-desist letter in a patent matter before the USPTO gets a memo headed "Privilege (patent agent-client)." The notice calls the privilege narrow, limited to what is reasonably necessary and incident to patent prosecution before the USPTO, with no reach beyond USPTO practice, and it refers matter-specific privilege questions to supervising counsel. For authority, the `/ip-legal:cease-desist` skill of Anthropic's claude-for-legal ip-legal plugin relies on *In re Queen's University at Kingston*, 820 F.3d 1287 (Fed. Cir. 2016).